A consultancy sells a data entry bot that drives desktop software with Claude. One customer runs on AWS, a second on Google Cloud, and a third on Microsoft's platform, and the developer wonders whether any of them will be left without screen control.

The computer use tool, which gives Claude screenshots plus mouse and keyboard control, is stable across all three. On the Amazon side, that covers Amazon Bedrock, including bedrock-runtime, and Claude Platform on AWS. For Google, it covers Claude Models on Google Cloud in both the Anthropic managed and Google managed forms. Microsoft Foundry is stable too, as is the Claude API. The developer still needs to pick a tool version that suits each customer's model: Claude Opus 4.7, for instance, supports only `computer_20251124`, which requires a beta header.